On Claude Platform, **Safety Case and Transcript storage** is an optional setting of Enterprise Frontier Safeguards (EFS, in beta). Leaving it without a bucket has a consequence: your team gets Safety Cases only if your organization has access to the Safety Cases API. When it shows **Not copied to your storage**, Anthropic isn't copying Safety Cases or Transcripts (readable prompt and response copies) to your storage.